`deniedModels`, the list that turns off Claude models in Claude Desktop on third-party (3P) 20.10192.0 or later, takes priority over `inferenceModels`, the list of models the picker offers. A denied model is left out of the picker even when `inferenceModels` includes it, and the app starts no chat, task, or Code session on it. The default model is normally the first entry of `inferenceModels`. If that entry is turned off, the next model in the list that isn't off becomes the default.